Kwame is designing a database table to mirror the Claude spending caps configured at his university, and he guessed that the cap would be a plain number in dollars. The Claude Enterprise Admin API (public beta, Enterprise plans with usage credits enabled) describes each cap as a SpendLimit object, a configured limit at one scope level:

```json
{
  "type": "spend_limit",
  "id": "spl_01AbCdEfGhIjKlMnOpQrSt",
  "created_at": "2026-05-01T12:00:00Z",
  "updated_at": "2026-05-03T09:14:11Z",
  "scope": { "type": "user", "user_id": "user_01AbCdEfGh" },
  "amount": "50000",
  "currency": "USD",
  "period": "monthly"
}
```

His column for `amount` must hold a string in minor units, so `"50000"` is 500.00 USD, and it must allow `null`, which means unlimited. The `type` is always `"spend_limit"`, the `id` starts with `spl_`, and both timestamps are RFC 3339. The `scope` is the level the limit is written at, `currency` is the organization's billing currency as an ISO 4217 code, and `period` is the recurring enforcement window.